GKE, Amazon EKS, and other Kubernetes clusters can all host `cma-sandboxes`, the Helm chart for per-session Claude Managed Agents (beta) sandboxes, once some setup is done. The cluster needs the Agent Sandbox controller from `kubernetes-sigs/agent-sandbox` (on GKE, the Agent Sandbox add-on), nodes that run gVisor, and a network plugin that enforces NetworkPolicy. Your own namespace needs Restricted Pod Security Standard labels, the dispatcher's TLS certificate, and a Secret that contains the environment ID and environment key.